An architect at a museum-conservation software firm is filling in a deployment checklist. The product's `claude-fable-5-2` calls hand declined questions to a backup model within one request, and she must mark where that behavior carries over: a bulk job, plus four cloud options.

The behavior comes from the server-side `fallbacks` parameter, a Claude API beta, written in Python as `fallbacks=[{"model": "claude-opus-4-8"}]`. Its reach is limited:

| Where | Status of `fallbacks` |
|---|---|
| Batches API | Rejected |
| Amazon Bedrock | Unavailable |
| Vertex AI | Unavailable |
| Microsoft Foundry | Unavailable |
| Claude Platform on AWS | Not listed in the docs |

The bulk job has to leave the parameter out of its requests, and without a fallback a refused request simply stops. On the four cloud platforms, the route is to register the client-side `BetaRefusalFallbackMiddleware` on the SDK client instead of sending `fallbacks`.